**Q: My ticket just says "move the PHP worker to the newer Claude API version." What do I actually change?**

Change the version of the SDK package. In the Anthropic PHP SDK, the Claude API version travels with the major version: requests use whichever API version was current when that major version came out. The task is therefore to upgrade `anthropic-ai/sdk` to a new major version. A minor or patch update keeps you inside the same major version and so on the same API version. If the target is `2026-10-21`, the first PHP SDK release that uses it is 1.0.0, and Anthropic's guide "Migrating to API version 2026-10-21" explains how to upgrade.